**Q: I was always told the `messages` array in the Claude Messages API only allows `user` and `assistant`. Is a `system` role valid there?**

That advice is out of date. An entry in `messages` on `POST /v1/messages` can have the role `user`, `assistant` or `system`. The content rules differ by role. User and assistant messages take the content type `MessageContentParam`, whose forms include an array of content blocks. A `system`-role message is narrower: its `content` is either a string or an array of text blocks (`TextBlockParam`).

```json
{"role": "system", "content": "Answer in one sentence."}
```

Blocks such as `container_upload` therefore do not belong in a `system` message.